**A confirmation followed by a second text block**

Some tool results from a desktop hold a brief acknowledgment and then another text block with a single line in it. That layout means the driver's tool method returned a line of text. Had it returned nothing, only the acknowledgment would appear, for example `Clicked.` after a click. Both outcomes belong to the computer toolset, a beta feature of Claude's Python and TypeScript SDKs, and apply to action tools such as `left_click`, `type` and `key`. The three tools outside this rule are `screenshot`, `zoom` and `cursor_position`.